A program, not a person, reads the results of a review that runs on a schedule, so the output has to be exit codes and fixed lines that a scheduler can grep. Three questions need answers: how the repository looks, whether the run succeeded, and whether anything failed. The Claude Cookbook scheduled repository reviewer (Claude Agent SDK, Python) signals all failures with a non-zero exit, confirms success alone with the completion line `REVIEW-RUN-COMPLETE`, and states its judgment of the repository on the `VERDICT` line.